A birdwatching field guide app has its species notes carefully divided into plumage, song and habitat pieces, which it sends to Claude as custom content documents in the Citations feature. The team is now adding a lookup tool for regional checklists and asks whether that dividing work must be rethought.

It carries over. The tool can return `search_result` blocks, the Claude Messages API format for citable content with a `source` and `title`, and these follow the same model as custom content documents. The developer decides where one text block ends and the next begins, those divisions become the citation boundaries, and citations refer to blocks by index. For a search result, the `search_result_location` citation gives `start_block_index` and an exclusive `end_block_index` into the `content` array. Small, focused blocks allow narrow citations, while one combined block is returned whole each time. Search result citations stay off until `citations.enabled` is `true`.